**Risk register: building a product on Claude Mythos 5.1**

Each entry records a risk of depending on Claude Mythos 5.1 (`claude-mythos-5-1`) and the team's response to it.

**R1. Access is conditional.** Anthropic offers this model only to organizations that have passed one of its verification programs. Response: apply to the program that covers our use case (the Cyber Verification Program is one example) before scheduling any build work. Verification unlocks the same model as Claude Fable 5.1, with identical specifications and prices.

**R2. The guaranteed lifetime has a floor.** The model was released on September 1, 2026, and its status reads "Active (verification required)". Retirement will come not sooner than September 1, 2027. Response: treat that date as the earliest possible retirement and plan a review ahead of it.

**R3. A newer model exists.** The current Mythos model is Claude Mythos 5.2. Response: read the guidance on migrating from Claude Mythos 5.1 to Claude Mythos 5.2, which Anthropic publishes inside the Claude Fable 5.2 migration guide.

**R4. Old sizing estimates are too generous.** On models before Claude Opus 4.7, 1M tokens held about 750k words. With the current tokenizer, which arrived with Claude Opus 4.7, the figure is roughly 555k words, or about 2.5M Unicode characters. Response: recompute every document budget with the lower number.

**R5. Very long outputs may be assumed to work in batch.** The `output-300k-2026-03-24` beta header raises output to as much as 300k tokens on the Message Batches API, but only for Claude Opus 5.5, Opus 5, Sonnet 5.5, Sonnet 5, Haiku 5.5, Opus 4.8, Opus 4.7, Opus 4.6 and Sonnet 4.6. Claude Mythos 5.1 is absent from that list, as are Claude Fable 5.2, Claude Opus 5.6 and Claude Sonnet 5.6. Response: do not promise 300k-token outputs from this model.